**Previewing custom skill deletion before doing it**

To see which uploaded custom skills would be removed before anything is lost, the Claude Cookbook notebook "Building Custom Skills for Claude" (October 15, 2025) runs its cleanup as a dry run first. In that default mode it prints the names it would delete and changes nothing. Deletion is permanent and happens only when the flag is turned off, at which point this Python loop runs with the notebook's own `delete_skill` helper and an Anthropic SDK `client`:

```python
for skill in notebook_skills:
    if delete_skill(client, skill["skill_id"]):
        success_count += 1
```

The function that offers both modes is `review_and_cleanup_skills(client, dry_run=True)`, and `dry_run=False` triggers the removal.